The four beta features that Anthropic announced for its API on May 22, 2025 were the code execution tool, the MCP connector (for Model Context Protocol servers), the Files API and extended prompt caching. According to Anthropic, these features, together with Claude Opus 4 and Sonnet 4, let developers build agents that execute code for advanced data analysis, connect to external systems through MCP servers, store and access files across sessions, and maintain context for up to 60 minutes. Anthropic said this needed no custom infrastructure.